**Showing the transcript path after each response in Claude Code**

To see where the session's transcript is saved every time Claude finishes a response, have a mod read `e.transcript_path` in a handler for `classic.Stop`. Passing the event along with `next(e)` makes the handler a pure observer: the end of the turn is unaffected, and any `Stop` hooks from settings files keep running. If you installed the mod and use a managed machine or a Team or Enterprise login, expect the built-in guard to skip this handler by default.

```javascript
on('classic.Stop', async ($, e, next) => {
  $.ui.log('Transcript saved at ' + e.transcript_path)
  return next(e)
})
```